**Exam problem with solution: thinking settings in a C# service**

**Problem.** A C# service uses the Claude API for a complex coding agent. It never sets `Thinking`, the C# SDK name for the `thinking` parameter. Deployment A calls Claude Opus 4.6, and deployment B calls a Claude 5 or later model. Both read the first content block as the answer and share a small `MaxTokens` (`max_tokens`) value.

(a) Which deployment thinks?
(b) What can break there?
(c) How would the other deployment get thinking?
(d) May the team assume that thinking can be disabled in B?

**Solution.**

(a) B. With the parameter omitted, thinking is on for Claude 5 and later models and for Claude Mythos Preview. It is off for other models, which includes Claude Opus 4.6.

(b) Two things. A response in B can start with `thinking` blocks, so the first block is not reliably the answer, and the service should choose blocks by `type`. In addition, `MaxTokens` counts thinking and response text together. It must be high enough for both, and a response that reaches the cap stops with `stop_reason: "max_tokens"`. Go uses the same `Thinking` and `MaxTokens` names, while Java and PHP write `maxTokens`.

(c) By requesting adaptive thinking, the feature that lets Claude determine how much reasoning each request needs. At the API level the setting is:

```text
thinking: {type: "adaptive"}
```

Claude 4.6 and later models and Claude Mythos Preview support it. A coding agent is a fitting use, since complex coding, multistep tool use and long-horizon agent loops are the agentic workloads it is meant for.

(d) No. The ability to turn thinking off, and the effort levels at which that is allowed, are specific to each model. The team must check them for B's model.